**Keeping a duplicate away from half-finished work**

Fatima is halfway through a billing change in a git worktree, a separate checkout of her repository. She wants a duplicate of her Claude Code conversation to fix a typo elsewhere. Her old habit was to add "don't touch my folder" to every such request.

Claude Code's `/fork` gives that instruction itself. The command copies the conversation into a background session listed in agent view, which is in research preview. A copy that is moved out of her worktree is told never to edit, run commands in, or enter that worktree, whatever the worktree isolation setting.

The rule concerns copies that were moved out, and their confirmation ends with `runs in the origin tree`. A confirmation ending with `edits this checkout` means the copy was not moved and works where she is.